**Same context edits showing up again after I send the token**

*Context editing on, Resumable Messages on. Resumed a paused Claude turn. Edits are identical to the previous request's. Expected new ones. Why?*

That is the rule for this pairing. Resumable Messages is a Claude API beta (header `resumption-2026-10-08`) in which a paused response returns a resumption token that you send back to continue the turn. Any request that carries an `available` token repeats the context edits made earlier. It makes new edits at one point only: after a server tool result. If your resumed request produced no server tool result, you see the earlier edits again and nothing further. If a server tool does return a result during that request, new edits can follow it.